In a Helm deployment of an MCP tunnel for Claude Enterprise, each pod's proxy should take connections only from the tunnel client running beside it. Keeping other callers out depends on an ingress policy that is switched on and on a cluster network plugin that actually enforces NetworkPolicy. The switch is `networkPolicy.ingress.enabled`, and it should read `true`. When another caller does get through, the proxy's log records `connection from a non-loopback address`, which is your cue to verify the value and the plugin.